Getting an explanation of some code, a simple to moderate change made on request, or detailed feedback on what a pull request modifies are three tasks that can be handed to Claude inside GitHub. The documented scope for implementation work is "simple to moderate code changes based on requests." The tool offering these question-answering, coding and review abilities is Claude Code Action, from the anthropics/claude-code-action repository.